Complexity in the Claude Security plugin's Early Reachability Audit is decided "by measures, not adjectives", with numbers recorded for each inventory item. The measures are the lines of code reachable on the path, the cyclomatic complexity of its functions, the number of message or record types accepted at the dispatch point, and the nesting depth and number of length or count fields in the parsed formats. Two more complete the set: allocation, free and pointer arithmetic sites in memory-unsafe languages, and state variables written before the boundary (authentication, victim interaction or a protocol state transition).